A checkpoint served last month cannot be downloaded again from the Compliance API once your Access Transparency transparency log (beta) has published a newer one, because historical checkpoints are never served. A verifier therefore saves each signed checkpoint it is given. Later it can ask for proof that the log extends a saved one, and the answer always runs to the latest published checkpoint. That proof comes from `GET /v1/compliance/transparency_log/consistency`.